**Code review: a per-developer cost rollup for the Claude Code Analytics API (Python)**

A teammate submitted this Python function. It receives the records from the `data` arrays returned by the Claude Code Analytics API, the Admin API endpoint for daily Claude Code usage, and should report estimated dollars per actor.

```python
def cost_by_actor(records):
    totals = {}
    for r in records:
        name = r["actor"]["email_address"]
        totals[name] = r["model_breakdown"][0]["estimated_cost"]["amount"]
    return totals
```

**Comment 1: not every actor has an email.** An actor is the user or the API key that performed the actions. Only `type: "user_actor"` includes `email_address`. The other type, `api_actor`, is identified by `api_key_name`.

**Comment 2: the assignment overwrites.** One actor can appear in multiple records on a single day, because the API emits a record per combination of dimension values such as `terminal_type` and `is_remote`. Daily totals require addition.

**Comment 3: index 0 drops models.** `model_breakdown` has a separate entry for every Claude model used, each with `model`, `tokens` (`input`, `output`, `cache_read`, `cache_creation`) and `estimated_cost`. Loop over the whole array.

**Comment 4: wrong unit.** `estimated_cost.amount` is in cents, so 113 is $1.13, not $113. Currency conversion is unnecessary, since `estimated_cost.currency` never differs from `USD`.

The revised version keys on the actor type as well as the name:

```python
def cost_by_actor(records):
    cents = {}
    for r in records:
        actor = r["actor"]
        if actor["type"] == "user_actor":
            name = actor["email_address"]
        else:
            name = actor["api_key_name"]
        key = (actor["type"], name)
        for m in r["model_breakdown"]:
            cents[key] = cents.get(key, 0) + m["estimated_cost"]["amount"]
    return {k: v / 100 for k, v in cents.items()}
```

Label the output as estimated cost, because the API reports these amounts as estimates.